Tomás, who maintains internal tools for an architecture firm, ran an agent that was supposed to outline an office relocation without touching anything. The streamed reply was short, no file-writing call was captured, and he searched his project folder for the outline in vain.

One more place is worth checking. According to the Claude Cookbook chief of staff notebook (September 2025), Claude's internal plan directory is `~/.claude/plans`, and the notebook looks there for plans stored as Markdown (`*.md`) files. It treats that directory as one of three possible outputs of plan mode (`permission_mode="plan"`) in the Claude Agent SDK for Python, alongside message text and Write tool calls. The path sits in the home directory, so the code expands `~` and confirms that the directory exists:

```python
import glob as glob_module
import os

claude_plans_dir = os.path.expanduser("~/.claude/plans")
if os.path.exists(claude_plans_dir):
    plan_files = glob_module.glob(os.path.join(claude_plans_dir, "*.md"))
```